**Is there a local check for plugin file errors?**

*Any way to catch a bad manifest before I push?*

Claude Code has a command for this. Run `claude plugin validate` with the path to the plugin folder:

```bash
claude plugin validate ./expense-reports
```

It runs on your machine and catches syntax and schema errors. When the manifest (`.claude-plugin/plugin.json`) and the component files parse, it prints `✔ Validation passed`. When they don't, it names the field that you need to fix.

If you plan to list the plugin in Anthropic's directory, note that this command covers syntax and schema only. The directory's README, license, and name checks run from the **Validate** button in the developer portal at claude.ai/directory/manage.